Claude Cowork went through an initial assessment at Airtree before the venture capital firm put it to use. The assessors were Airtree's IT Security, Risk and Compliance managers. The firm also maintains a record of usage for accountability. Partner Jackie Vullinghs listed both measures when Anthropic asked how Cowork fits Airtree's requirements for handling sensitive information across the investment lifecycle.